A Claude user who wants to expose a local service, route and secure traffic, or receive webhooks can find a plugin for those jobs in the Claude marketplace. The listing names these three uses, adds "and more," and offers the option to add the plugin to Claude. The plugin is called Ngrok Agent Skills, and its address is claude.com/marketplace/plugins/ngrok-agent-skills.